`text_editor_20250124` is a version of the text editor tool, which lets Claude view, create and edit files. It is optimized for Claude Sonnet 3.7, and its capabilities are identical to those of the version before it, `text_editor_20241022`. In the tool's change log, the entry for `text_editor_20250124` carries the date March 13, 2025, and it records the point at which the text editor tool received standalone documentation.